**Annotated transcript: a warehouse agent's tool loop in the Claude Messages API**

This outline shows the `messages` array of an inventory agent, with one entry per line. Entries marked `system` are mid-conversation system messages, which are operator instructions placed inside the conversation and supported on select Claude models.

```text
0 user       asks which pallets are overdue
1 assistant  tool_use block
2 user       tool_result block holding the supplier's status page
3 system     short reminder, clear_at: "next_user_message"
4 assistant  ends in a server tool result (paused)
5 system     text block
```

**Between 1 and 2.** No system message with content fits here. Separating a `tool_use` block from its `tool_result` returns a 400 error.

**Entry 2.** The supplier's page came from outside the conversation, so it remains in the `tool_result` block. Retrieved documents and other web content get the same handling, and Anthropic's guidance on mitigating jailbreaks and prompt injections continues to apply.

**Entry 3.** Directly after the `user` turn with the results is a legal slot. This reminder is turn-scoped, meaning it stops rendering once another user message follows, and it needs the `mid-conversation-system-clear-at-2026-08-21` beta header:

```json
{"role": "system", "clear_at": "next_user_message", "content": "List pallet IDs only."}
```

Only text is allowed in it. Adding `tool_addition`, `tool_removal`, `output_config` or `cache_control` is rejected. Once cleared, entry 3 is still sent in every later request, byte-for-byte.

**Entry 5.** A paused `assistant` turn can be followed by `text` blocks. Had the agent tried a tool change (a beta feature) here with `tool_addition` or `tool_removal`, the API would not have accepted it. The agent resumes the turn first and sends the change in the next `system` message.